**Fitting Claude Desktop to a Microsoft-based organization**

Third-party (3P) deployments of Claude Desktop gained several capabilities in v1.24012.0 (2026-07-21) that concern organizations working with Microsoft services. They fall into three areas: signing in, working with messages, and presenting the deployment to users.

Sign-in to Azure AI Foundry is governed by the `inferenceFoundryAuthFlow` key. The release gave that key a `broker` option, under which the operating system's native account broker handled sign-in on Windows and Company Portal handled it on macOS. Its purpose was to let sign-in satisfy Conditional Access policies that require a compliant device. The option is limited to those two operating systems.

For messaging, the release added Microsoft 365 Teams tools. They covered sending to a chat, a channel or a thread, creating a chat, and @mentioning people. Outlook reply drafts gained support for formatted bodies at the same time.

Presentation was addressed by three keys, none of them specific to Microsoft. `deploymentDisplayName` customized the deployment name, and `deploymentDisplaySubtitle` added an optional subtitle; both appeared in the account menu and the sidebar. `userContentRendererUrl` named the HTTPS origin that renders artifact and file previews, with the default Anthropic-hosted renderer used when the key is left unset.

A later release, v1.25927.0 (2026-08-04), made a breaking change to the nested v2 bootstrap response. The two display keys moved under `appearance` and the renderer key under `workspace`, while the flat MDM key names stayed the same:

```json
{
  "appearance": {
    "deploymentDisplayName": "Acme Engineering",
    "deploymentDisplaySubtitle": "Platform team"
  },
  "workspace": {
    "userContentRendererUrl": "https://previews.example.com"
  }
}
```